The Financial Datasets plugin for Claude is meant for researching companies and markets. Its Claude marketplace listing names the data it covers: real-time and historical prices, primary-source SEC filings (documents filed with the U.S. Securities and Exchange Commission), financial statements and metrics, earnings, operating KPIs (key performance indicators), news, insider and institutional ownership, index fund holdings, and interest rates. Stock screening is also on the list.